**Q: I'm new to budgeting for AI. How do I judge whether a Claude project is worth what we spend on it?**

Anthropic's August 2026 post "A guide to cost visibility and control in Claude" suggests two questions. First, what would the work have cost without AI, whether in resources, in time, or in never attempting the project at all? Second, is the task hard, requiring judgment and reasoning, or is it just large, meaning a high volume of straightforward work?

The two questions are answered differently. According to Anthropic, the first answer is specific to your business and needs, and no vendor can measure it for you. The second can be addressed by matching the model to the work, so that hard tasks and large tasks each go to a model suited to them.